Three outcomes are possible when script execution or uploads are switched on in the Claude SDK browser toolset (beta, Python and TypeScript). With an approval callable supplied, the SDK consults it before each call. With none supplied, construction stops at a configuration error. With `null` supplied in TypeScript, construction succeeds and every call to every member (action) is then refused. The option in question is `confirm`, and the two members that demand it, both off by default, are `javascript_exec` and `file_upload`.